A Claude API stream handler for tool input sees one `content_block_start`, some number of `input_json_delta` events and a closing `content_block_stop`. That sequence holds whether the API buffers and validates each parameter first, which is the default, or sends fragments as soon as they are generated. Only the timing and the validation guarantee differ between the two modes. The unbuffered mode is selected by setting `eager_input_streaming: true` on the tool.